Sofia runs a two-person app studio. She gave Claude a task on her second app's repository and got an error saying it couldn't get to the code. She wonders whether she has to rebuild her whole setup.

She is using Claude Code Projects (public beta), where each task runs as a thread that Claude starts from the project conversation. For a GitHub repository access error, the first step is the button the error message offers, for example **Install on GitHub** or **Select repositories**. When the message has no button, she follows the steps for setting up GitHub access instead.

One step remains after access is repaired. Sofia returns to the project conversation and asks Claude to start a new thread for the same work.